An internal knowledge manager at a large biopharma firm watches new hires repeat questions that older teams answered years ago, because the answers sit in separate departmental archives. He looks for a peer company that has described tackling the same problem with AI. BMS did so in a testimonial on Anthropic's Claude for Life Science Teams page. It called AI "the single most powerful opportunity BMS has to accelerate our mission for patients." BMS credited Claude with three things: agentic capabilities, pace of innovation, and security. According to BMS, these let it "unlock decades of siloed knowledge for every employee," meaning knowledge that was held apart in separate groups, and operate in a fundamentally different way as a company in the next decade of biopharma.